An extra 120 hours per month became available for feature development at Vambe once debugging shrank to 10% of the engineering workload, down from 40%. The Claude Platform case study lists this among the Chilean conversational AI startup's results with Claude, together with onboarding of customers in three days where it had taken seven.